`anthropic-version` is listed as a request header for the Claude API's Update API Key endpoint (`POST /v1/organizations/api_keys/{api_key_id}`). Its type is string, and for this endpoint it is marked optional. The example curl request for updating a key does include it, with the value `2026-10-21`, passed through the `-H` flag as shown here:

```bash
-H 'anthropic-version: 2026-10-21'
```